A recipe app's only backend engineer, Tomasz, wants his server to ask Claude for a short description of each new dish and store the result. So far he has pasted dish names into a chat window and copied the text back into his database.

His code can make that call directly on the Claude Platform. With Anthropic's SDK, he sends an API request to Claude using `messages.create` and reads back a structured response that his program can work with. The SDK is available for Python as `anthropic` and for TypeScript as `@anthropic-ai/sdk`.

Before the first request, Tomasz needs a Claude Console account, an API key from platform.claude.com, and credit on the Console's Billing page. The Claude Academy course Claude Platform 101 teaches this step, and its lesson "Your first API call" uses the TypeScript SDK with Node and npm.